**What goes in `authorizationServer` for a remote MCP server in Claude Desktop on 3P?**

It takes a JSON array of strings. Each string is an issuer URL that the OAuth sign-in is allowed to use. You write it inside the `oauth` object of a `managedMcpServers` entry whose `transport` is `http` or `sse`, in the mode the configuration window calls "Bring your own client" (`oauth.mode` `byo`). Presets pre-fill the value. If you have no preset and aren't sure, ask the admin of your identity provider (IdP).

```json
{
  "transport": "http",
  "url": "https://mcp.example.com/mcp",
  "oauth": {
    "mode": "byo",
    "clientId": "<client-id>",
    "authorizationServer": ["https://idp.example.com"]
  }
}
```

Keep `clientId` next to it. In this mode, an entry that sets `authorizationServer` without `clientId` is dropped by the app.